When a restaurant group dismisses a regional manager, its workflow tool turns off the directory account and marks the task done. The developer notices a gap: disabling the identity provider account alone might not end Claude Enterprise sessions that are already open.

Keeping someone out of a Claude Enterprise organization takes three steps, in this order:

1. Sign the person out of the identity provider.
2. Sign them out of Claude with the Admin API's `POST /v1/organizations/users/{user_id}/sign_out` (in beta).
3. Remove them with `DELETE /v1/organizations/users/{user_id}`, or disable their identity provider account if the organization requires single sign-on.

Step 2 is not enough alone, since the person can sign in again right away. Both requests need an Enterprise Admin API key with `write:members`. Removal returns 400 under SCIM provisioning, and members with administrative roles cannot be removed through the API.